A user who shares a Claude chat by email invite on claude.ai and then keeps talking to Claude will find that the invited people can't see the newer messages. Their view is fixed at the moment of sharing and doesn't follow the live conversation. To bring all of them up to date at once, swapping the earlier snapshot for the chat's present state, the sharer opens the share dialog and clicks "Update shared chat."